# Decision guide: new secret, runner restart, or neither?

This guide is for operators of Claude Code self-hosted environments, which are in public beta on Team and Enterprise plans. A runner is the process on your host that executes cloud sessions. The environment secret, shown in the admin UI as an environment key, is the value a runner is started with. Find your situation below.

**Someone outside the intended group may have seen the secret.**
Replace it, and use the suspected-compromise steps in the Claude Code "Deploy to production" guide. The routine rotation procedure is meant for the next two cases.

**Nobody can find the secret.**
claude.ai displays it only once, so a new one is needed. An Owner goes to claude.ai/admin-settings/cloud-environments, opens the environment's **Configuration** tab, and selects **Issue new key**. Distribute the new secret to the runners, and then have the Owner revoke the old one on that tab.

**A rotation is planned.**
Follow the same order as for a lost secret: issue, roll out, then revoke.

**You archived or deleted the session, and the runner logged `[runner:exit] account workload drained — exiting`.**
A plain restart of the runner is enough.

**The session never started, and the runner logged the same drained message.**
Correct whatever made the session fail before you bring the runner back up.

**Claude finished its first turn and you have more to say.**
Do neither. The runner is still running and the session is still attached to it, so you can send the follow-up directly:

```bash
claude -p "your message" --cloud <session-id>
```